**Signing commits with GPG while Claude Code sandboxes shell commands**

A developer who signs Git commits with GPG may find that commits attempted by Claude fail once Claude Code's Bash sandboxing, which limits what Claude's shell commands can access, is turned on. The cause is that `~/.gnupg` is hidden from sandboxed commands by default. Two routes get the commit made, and both avoid the sandbox: typing `git commit` in a terminal of your own, or approving an unsandboxed retry when Claude proposes one. The error that identifies this situation is `gpg: signing failed: No secret key`.